The support agent that Noor built for a camera shop keeps quoting forum threads, when she wants answers drawn only from the manufacturer's manuals.

Managed Agents lets her limit where the built-in `web_fetch` tool goes. In its override, `allowed_domains` restricts fetching to URLs whose host is a listed domain or a subdomain of one. The opposite field, `blocked_domains`, forbids fetching from the listed domains and their subdomains. The two cannot be combined, so Noor has to pick one. Since she knows the single site she trusts, she chooses the allow list.

```json
{
  "type": "agent_toolset_20260401",
  "configs": [
    {"name": "web_fetch", "allowed_domains": ["example.com"]}
  ]
}
```

A page on docs.example.com also qualifies, being a subdomain. This built-in toolset entry goes in `tools` on the Claude API's Create Agent endpoint (`POST /v1/agents`), which is in beta and requires `managed-agents-2026-04-01` in the `anthropic-beta` header.